An insurance firm's automation manager, Tomás, has chosen how his AI agents will relate to one another, but a claim still has to pass through intake, assessment and payout in a fixed order, with some steps running only when certain conditions hold. He needs a layer that governs that sequence.

Anthropic's guide "Building Effective AI Agents" describes agentic workflows as filling this role. They support both centralized multi-agent patterns (a supervisor delegating to specialists) and decentralized ones (peers coordinating directly). An agentic workflow provides structured orchestration for multi-step processes: it defines the sequence in which agents execute tasks and the conditions under which they do so, across distributed environments. For Tomás, the workflow is where he would set that payout follows assessment and which conditions trigger each step.